**Before rotating observability credentials with Terraform**

Revoking old credentials at your observability platform cuts off exports if the OpenTelemetry destination in your Claude API organization is still using them. That happens when `terraform apply` tries to swap in new ones, the Anthropic Terraform provider is running on an organization-scoped personal or service account key, and the API refuses that key. The destination then retains its previous credentials. For edits to destinations, external keys or workspace members, the provider block should hold a credential with `org:admin`.